**Q: Which project's sandbox settings does a Claude Code background session pick up?**

A Claude Code background session reads settings from the folder it runs in. That includes Bash sandbox settings stored in `.claude/settings.local.json`, the file that applies to one project. If a background session isn't following the sandbox settings you expected, look at which folder it runs in and what that folder's settings contain. Claude Code can also ignore entries in `.claude/settings.local.json`, such as when managed settings set `allowManagedDomainsOnly` to `true` or `allowUnsandboxedCommands` to `false`. For sandbox settings that should apply across projects, use `~/.claude/settings.json` instead.